The developer of a catering company's menu-planning tool needs help from the events manager, who will review and adjust the instructions given to Claude. The manager lives in spreadsheets all day and backed away when shown a GitHub repository of lessons. Something smaller and more familiar would get her started.

Anthropic publishes a lighter-weight version of its prompt engineering tutorial as an interactive spreadsheet in Google Sheets:

https://docs.google.com/spreadsheets/d/19jzLgRruG9kjUQNKtCg1ZjdD6l6weA6qRXG5zLIAhC8

It is one of two tutorials that Anthropic suggests to interactive learners as a starting point in place of the written guide. The other is the example-filled GitHub tutorial on fundamentals, anthropics/prompt-eng-interactive-tutorial, which was written for Claude 3 models. The developer sends the manager the spreadsheet link. For the production prompt, the developer relies on "Prompting best practices," Anthropic's living reference for prompting Claude.